A dashboard of per-group activity for a Claude Enterprise organization usually needs a readable label and a reliable key. With `group_by[]=rbac_group_id`, the Claude API's List User Activity endpoint (`GET /v1/organizations/analytics/users`, beta, `read:analytics` scope) can supply both for each RBAC (role-based access control) group. The key to rely on is `rbac_group_id`, which stays stable. The label comes only when name resolution is available, and it is null for a deleted group or a name that could not be resolved. That display-name field is `rbac_group_name`.